**Locking down one tool, and what clients see when it refuses**

Samir's C# server offers several read-only tools and one that deletes records. He wants stricter rules for the delete tool only, and he hopes that a client will ask the user for the extra permission when it is refused.

The Model Context Protocol (MCP) C# SDK covers the first wish: it supports per-tool authorization with the `[Authorize]` attribute. The second wish isn't met. When an `[Authorize]` check on a tool fails, the server returns a JSON-RPC error and sends no `403` challenge. Clients therefore can't use it to begin step-up authorization, in which a client requests a scope, or permission, that its token lacks.

By contrast, a scope policy on the whole MCP endpoint, paired with an `OnForbidden` handler in ASP.NET Core's `AddJwtBearer`, does produce a `403` challenge. The C# SDK documentation explains `[Authorize]` under Identity and Role Propagation.